Requests to a small booking service wait on one another even though most of them are independent, and the freelancer maintaining it suspects that work is happening one step at a time. She can borrow a checklist from Anthropic's CLAUDE.md guide, published November 25, 2025. Its example Claude Code custom slash command, a prompt saved as `.claude/commands/performance-optimization.md` and run as `/performance-optimization`, names five async and concurrency problems for Claude to check:

```markdown
### Async & Concurrency
- Blocking I/O operations that should be async
- Sequential operations that could run in parallel
- Missing Promise.all() or concurrent execution patterns
- Synchronous file operations
- Unoptimized worker thread usage
```

Her suspicion matches the second and third items: sequential operations that could be parallel, and missing `Promise.all()` or similar patterns. Keeping the list in a command file spares her from retyping it for each review.